**Walk through in changes** is a button on the **Code review** card, which shows `/code-review` findings in local, SSH, and WSL sessions of Claude Code in the Claude Desktop app. Clicking it opens the diff view and lets you step through the findings one at a time. A finding that falls in the current diff appears at its line, and there you can click **Fix this one** or dismiss it.